The Cyber Verification Program is one Anthropic program that can be combined with Enterprise Frontier Safeguards (EFS), which is in beta. Some other Anthropic access programs can't be combined with EFS. For that reason, a company seeking EFS for its Claude organizations should tell its Anthropic account team, or Anthropic support, which programs those organizations use.